To run Enterprise Frontier Safeguards (beta) with Anthropic Human Review turned off, you get approval from Anthropic. That approval can surface while you attach customer-owned storage (External Storage) to a workspace with the Admin API. The attach request already has two codes about approval for the storage, `grant_required` and `authorization_check_unavailable`; the one linked to Anthropic Human Review is `approval_required`.